To determine the treatment arm of a trial it is drafting, one of Claude's sample skills relies on a statistically significant sample size calculator. The skill in question produces initial protocol drafts for phase 2 or phase 3 trials of investigational drugs and new medical devices, and it is called the Clinical Trial Protocol Draft Generation demo skill. Being a sample, it should be reviewed and adjusted to fit the user's workflow.